**Upgraded web search to `_20260209` and the API now rejects my existing code execution tool.** The same request worked before the upgrade. What's the conflict?

Most likely it's the version of that code execution tool. The `_20260209` and later versions of the Claude API's web search and web fetch tools run code execution internally to apply dynamic filters to results, and the API refuses older code execution versions alongside them.

You have two fixes. Move your tool to `code_execution_20260120` or later. Or, if you included it only to support filtering, remove it. No `code_execution` tool is required for dynamic filtering: when filtering runs, the API provisions code execution for the request automatically, and web search and web fetch share a single execution container.